The desktop extension allowlist is a Claude Desktop feature that can be enabled to keep a list of allowed desktop extensions. Desktop extensions themselves are supported in Claude Desktop, Anthropic's desktop app for Claude, and can be used to deploy enterprise-grade MCP servers, MCP being an open standard. The Claude Help Center covers turning the allowlist on and working with it in "Enabling and using the desktop extension allowlist."